**Decision guide: where should a Claude Code approval gate live?**

In Anthropic's AI-native SDLC playbook (August 21, 2026), a hook is a script that runs before Claude acts and returns one of three outcomes: allow, ask or block. The questions below apply the playbook's guidance to choosing and placing one.

**Does a named person have to approve the action?** Use ask, which pauses the action until that person approves. The playbook says release gating needs exactly this.

**Is the gate unrelated to deployment?** A hook still fits, because hooks run wherever Claude acts. During Build they can block edits to migrations and infra that lack a change ticket, and during Test they can stop the agent editing test files on a fix task.

**Is it a team hook or a non-negotiable one?** Team hooks belong in `.claude/settings.json` in git. Non-negotiable hooks belong in managed settings, which the platform or IT admin owns and individual engineers cannot turn off.

**Must the gate hold every time?** Choose managed settings, since a project-settings hook doesn't run when Claude starts in a subfolder.

**Is `allowManagedHooksOnly` switched on?** In that case only managed hooks, Agent SDK hooks and hooks from plugins that managed settings force-enable will run. Hooks in user, project and local settings are blocked, `.claude/settings.json` among them, so the gate has to be defined in the managed file's own hooks block.

**Which tools can deploy?** The playbook's sample gate is this `PreToolUse` entry, whose script is made executable with `chmod +x`:

```json
{
  "matcher": "Bash",
  "hooks": [
    { "type": "command",
      "command": "\"${CLAUDE_PROJECT_DIR}\"/.claude/hooks/production-gate.sh" }
  ]
}
```

It inspects Bash commands only. Any deploy tool that Claude calls over MCP needs a gate of its own.